After enabling a consulting model, a request that saves an agent or opens a session may come back with a 400 validation error in Claude Managed Agents (beta). Check the models first, since an invalid agent and advisor pairing is refused at both of those points. Then check names: an agent in the `predefined_agents` of `subagents` or `workflows` can't use the reserved name `anthropic.advisor` while the setting is on. Those lists are also no place for the consulting model itself, which is configured through `advisor`, a setting Amazon Bedrock doesn't support.